When a restaurant cancels its menu-translation subscription, the vendor's back end should end the billing tie to that restaurant's Claude organization. Since an HTTP client rewrite, the call returns `404` for every restaurant, even ones whose profiles are visible in the Claude Console.

Under Linked billing in Claude Platform OAuth (a Beta Service), the unlink endpoint returns `404` both when the user profile doesn't exist and when the beta header is missing. The status check, `GET /v1/user_profiles/{id}`, reports a missing beta header as `400` instead. On unlink, `400` means that `oauth_app_id` is missing or isn't in the form of a client ID. A complete request, with the operator service account's access token, looks like this:

```bash
curl https://api.anthropic.com/v1/user_profiles/uprof_01HV9Z/unlink \
  -H "authorization: Bearer $ANTHROPIC_AUTH_TOKEN" \
  -H "anthropic-version: 2026-10-21" \
  -H "anthropic-beta: user-profiles-search-2026-08-30" \
  -H "content-type: application/json" \
  -d '{"oauth_app_id": "clid_01ABcDeFgHiJkLmNoPqRsTuV"}'
```